What must be removed from a Claude Enterprise MCP tunnel that your install used in error? Two things qualify: the tokens your install and its added hosts used on it, apart from any that its own installs still use, and the certificate authority (CA) matching your install's fingerprint. The CA is spared if a different install on that tunnel prints an identical fingerprint. An Owner carries this out from that tunnel's page after the domain or ID is corrected, in the step that revokes credentials on the wrong tunnel.